**Time to rotate our encryption key. I assume I just point the Workspace's `external_key_id` at a new key config?**

That won't work. In the Claude API, a Workspace's `external_key_id`, which identifies its customer-managed encryption key (CMEK) configuration, is write-once. After a key has been attached to a Workspace, you can neither detach it nor swap in a different one.

Rotation happens in your cloud key management service instead. Rotate the underlying key on your cloud KMS, and the key material changes while the Workspace's `external_key_id` keeps the same value. You'll keep seeing the original ID in the `BetaWorkspace` object after a rotation, which is the expected result.